**How to handle both shapes of `content` in Python**

Every file frame that Inference hooks (Claude Enterprise, file checks in beta) sends to your AI security server has a `content` object inside `file`. It holds either the file or an explanation of its absence. The function below assumes the request's signature is already verified. `scan_bytes` and `decide_without_bytes` are your own policy functions, each returning a verdict body.

```python
import base64
import binascii


def file_verdict(frame):
    content = frame["file"]["content"]
    if content["type"] == "base64":
        try:
            data = base64.b64decode(content["data"], validate=True)
        except binascii.Error:
            return {"action": "deny"}
        return scan_bytes(data)
    # "not_sent": reason is "not_enabled", "not_supported", or None
    return decide_without_bytes(frame)
```

**Step 1: decode.** For `base64`, `data` is the entire file as the upload route received it, padded, per RFC 4648 section 4. Clean decoding says nothing about safety. The bytes come from the caller unchecked, so `scan_bytes` may meet a malformed file or one built to harm a parser.

**Step 2: decide without bytes.** For `not_sent`, `not_enabled` means your organization hasn't turned content on, `not_supported` means this upload route doesn't send content, and `null` (`None` in Python) means neither fits. Keep this branch after content is turned on. It can still use `sensitivity_labels`, which doesn't depend on `content`.

**Step 3: make room.** Bodies arrive uncompressed, and content makes a frame about a third larger than the file, so a file at the default 30 MiB limit produces roughly 40 MiB. Frames without content are small. Before an Owner turns on **Send file content**, accept bodies up to 64 MiB, the ceiling for any frame, and expect many server defaults to be far lower. The alternative is for an Owner to lower **Largest file size (MB)**, which leaves prompt frames unchanged.